Someone at a board game publisher copied a complete YAML snippet from a colleague's chat message to let the rules-lookup agent use a second tool service. He is about to paste it at the bottom of the server's settings file, which already has a block starting with `mcp:` further up.

For self-hosted Claude Managed Agents, the new hostname belongs in that existing block. The `mcp` section holds the allowlist of Model Context Protocol (MCP) servers, which give agents tools for other systems, and when the settings file already has one, that is the section to edit. If it lists `mcp.example.com` today, the edited version adds a line under the same key:

```yaml
mcp:
  allowed_hostnames:
    - mcp.example.com
    - tools.example.com
```

After editing, he applies the change and then adds the new server's URL to the agent with the MCP connector.